Once an incident has been triaged, the team has to keep people informed and keep a record of the fix. An internal status update, a customer message where one is needed, a war room and an update cadence belong to Phase 2, Communicate. Writing down the mitigation steps taken, maintaining a timeline of events and confirming that the incident is resolved belong to Phase 3, Mitigate. Both phases are defined by the incident-response skill in the Engineering plugin of Anthropic's knowledge-work-plugins repository.